# Lab exercise: seed a notes folder for Claude Fable 5

**Goal.** Give a Claude Fable 5 agent that builds weekly sales reports a memory system, meaning a place where it records lessons from previous runs and looks them up later. The model performs particularly well with one, and the storage can be as simple as a Markdown file. This lab uses a folder named `lessons/`.

**Part 1: set the note-keeping rules.** Add the suggested memory prompt:

```text
Store one lesson per file with a one-line summary at the top. Record corrections and confirmed approaches alike, including why they mattered. Don't save what the repo or chat history already records; update an existing note rather than creating a duplicate; delete notes that turn out to be wrong.
```

**Part 2: bootstrap from history.** Past sessions can fill the store at the start. Name the location in the request:

```text
Reflect on the previous sessions we've had together. Use subagents to identify core themes and lessons, and store them in lessons/. Make sure you know to reference lessons/ for future use.
```

**Part 3: make a request that carries its reason.** Claude Fable 5 tends to perform better when a prompt states intent, because it can connect the task to relevant information instead of inferring the purpose. This matters especially for long-running agents drawing on multiple workstreams. Fill in the template "I'm working on [the larger task] for [who it's for]. They need [what the output enables]. With that in mind: [request]."

```text
I'm working on the quarterly review for the regional managers. They need to compare territories at a glance. With that in mind: build this week's report.
```

**Check.** Open `lessons/` and look for one lesson per file, a summary line on top, both corrections and confirmed approaches, and no duplicates.